**Preserved thinking and the direction of a model switch**

Preserved thinking, the carrying of a model's thinking blocks across turns, depends on which model receives the replayed block. For blocks produced by Claude Fable 5.1 or Claude Mythos 5.1, the rule announced on September 1, 2026 was that a block is kept only for the model that wrote it or for a newer one. Sending the same conversation to an earlier model makes the Claude API drop those blocks from the replayed history.